Emails going to spam, high bounce rates and sender reputation problems are deliverability issues that the ActiveCampaign plugin for Claude has a component to diagnose and fix. Domain authentication, which the plugin's listing spells out as SPF/DKIM/DMARC, is a fourth topic that calls for it. When a user mentions any of these, the intended component is `deliverability-advisor`.